Coding agents check their own work and iterate better when handed a specific set of valid tests, since they need more context and direction than humans, who are good at dismissing failures irrelevant to their change. A second reason to select tests is scale: running the whole suite on each change works only up to a point, after which continuous integration (CI) gates grow longer, costlier and less trustworthy. Sachin Malhotra makes both arguments in his September 14, 2026 article about Anthropic's test impact analysis service.